**Q: Why is MCP so cautious about small additions? If a feature flops, can't they just pull it in the next release?**

Not realistically. For a protocol as widely adopted as the Model Context Protocol (MCP), adding is easy and removing is nearly impossible. The design principle "stability over velocity" therefore treats every addition as a permanent commitment, and as a cost that client implementers bear to support it.

The two possible answers to a proposal aren't symmetric: saying "no" today leaves the door open, while saying "yes" closes it forever. For that reason MCP moves deliberately and optimizes for decades rather than quarters.